**Optional fields are exempt from the enum removal**

Before removing an enum reference during a move to Claude API version `2026-10-21`, check whether the field is required. Only required fields with a single possible value lose their enum type, and an optional `type` keeps the one it had. In Ruby SDK v2 you can see this on `Anthropic::Beta::BetaManagedAgentsGlobToolConfigParams`. The PHP SDK leaves the enum on `Anthropic\Beta\Environments\BetaPackages`, and Java SDK v3 leaves it on `BetaManagedAgentsBashToolConfigParams`.